Priya maintains a nightly script that pulls her company's list of Slack workspaces where Claude is set up. Some nights it fails, and the log shows only a status number, because the script throws the response body away.

The script calls the beta Claude Tag method List Slack Workspaces in the Claude API (`GET /v1/organizations/claude_tag/slack_workspaces`), which lists the set-up Slack workspaces an organization owns. This method reports its own error codes inside the response body, in the field `error.details.error_code`. Priya should keep the body on failure and log that field:

```bash
curl -s https://api.anthropic.com/v1/organizations/claude_tag/slack_workspaces \
    -H 'anthropic-version: 2026-10-21' \
    -H 'anthropic-beta: experimental-claude-tag-2026-10-21' \
    -H "Authorization: Bearer $ANTHROPIC_API_KEY" \
  | jq '.error.details.error_code'
```

A value such as `api_key_scope_missing` then appears in her log. The method can also return the Claude API's general HTTP errors, so she should record the HTTP status as well.